Contract review, preparation for litigation, and regulatory work all depend on getting key information out of legal documents quickly and accurately. Anthropic's Claude model can shorten that effort with its natural language processing capabilities: it produces summaries, extracts the important points, and speeds up the related research. On Claude Platform, this use case is called legal summarization.